**`ENABLE_TOOL_SEARCH=auto:N`**

`auto:N` is a value of the Claude Agent SDK's `ENABLE_TOOL_SEARCH` environment variable. It behaves like `auto`, which loads tool definitions upfront until the deferrable ones reach 10% of the context window, but N replaces the 10 with your own percentage. With `auto:5`, tool search (on-demand loading of tool definitions) activates when the definitions it can defer reach 5% of the context window. A lower N activates it sooner.